Deleting a deny or ask rule on Bash, Edit or Read partway through a Claude Code session isn't enough to make critical-path removals run unprompted. Once such a rule was present at launch or read during the session, the usual prompt or denial stays until the rule is gone and `claude` has been restarted. If the goal is only to exclude a tool, `--tools` does that in place of a deny rule. This limit applies to `CLAUDE_CODE_EVEN_MORE_DANGEROUSLY_SKIP_PERMISSIONS`, the `bypassPermissions` mode variable for v2.1.311 or later that suits only isolated, expendable environments.